Finding a chat or a remote session that still exists after its project is gone is an expected result in claude.ai's new projects experience. Some chats can outlast the project, and so can some of the project's remote sessions. Neither case means that the project itself survived, since a 200 from the delete means the project is gone. These leftovers are a stated limit of Delete project in the Compliance API, which only Claude Enterprise organizations can call.